Only `workflows: {"type": "disabled"}` turns off dynamic workflows on a Claude Managed Agents agent (beta) whose `multiagent` type is `multiagent_20261001`; otherwise they are on. A workflow run suits work with many pieces, such as hundreds of documents. The recommended configuration writes the enabled value explicitly and adds a `system` prompt line about when to start a run. Skip that setup if the user has said not to use workflows or asked to keep the agent's cost down. On Amazon Bedrock this type is not accepted. In Python:

```python
system="For a change across many files, start a workflow run that reviews them in parallel.",
multiagent={"type": "multiagent_20261001", "workflows": {"type": "enabled"}},
```